Because the overview page normally exists already from the build, refreshing it calls for targeted edits: the status pill, IDs and stat cells, run-log rows, eval verdicts, schedule, Console links and v1/v2 next directions. A full write of `agent-overview.html` happens only once, and only when that file or its stylesheet is absent; in that case the CSS is copied from the launch-your-agent skill's `references/` folder beforehand. The stylesheet, `overview.css`, always stays linked rather than inlined. Claude follows these rules under the `wrap-up` skill for Claude Managed Agent builds in anthropics/launch-your-agent.